**Q: One of our dates is slipping. I expect roadmap-update looks at the knock-on effects too, and not only the item I'm moving. Is that so?**

It does. When you shift dates with the roadmap-update skill in Anthropic's Product Management plugin, Claude is instructed to identify downstream impacts on dependent items, meaning the other work that relies on the item being moved. The skill gives Claude two more instructions for this "move timeline" operation. One is to ask why the date is moving, with scope change, dependency slip and resource constraint listed as possible reasons. The other is to flag any items that move past hard deadlines.